One request is enough to both create a user profile on Claude Platform and mark the end customer as eligible, for Enterprise Frontier Safeguards (EFS) or for zero data retention (ZDR) alike. SDK and CLI users make it through the beta create method, passing the beta along. The create request needs two additions, the `policy_attestations` field and the beta named `platform-efs-attestation-2026-11-05`. Some SDK languages spell the field differently:

```
Java, PHP: policyAttestations
C#, Go:    PolicyAttestations
```